**Code review: IAM permissions for a self-hosted sandbox worker on Claude Platform on AWS**

The change under review gives a Claude Managed Agents environment worker this statement:

```json
{
  "Effect": "Allow",
  "Action": "aws-external-anthropic:*",
  "Resource": "*"
}
```

**Comment 1: this is full access.** The statement is equivalent to `AnthropicFullAccess`, the AWS managed policy that grants `aws-external-anthropic:*`. AWS offers four others for Claude Platform on AWS: `AnthropicReadOnlyAccess` (`Get*`, `List*`, `CallWithBearerToken`), `AnthropicInferenceAccess`, `AnthropicLimitedAccess`, and `AnthropicSelfHostedEnvironmentAccess`. All five use `Resource: "*"`, so they differ in actions only.

**Author's reply:** Would `AnthropicLimitedAccess` do? It includes self-hosted environment work.

**Comment 2: it works, but it reads far more than a worker needs.** That policy contains the `Get*` and `List*` wildcards. In every workspace, the worker could read the contents of files, skills, and memory stores, along with batch results and session conversation history. It could also see agents, environments, vaults, webhooks, all user profiles in the account, registered encryption key ARNs with their metadata, telemetry destinations, and the organization's usage and cost data. With the Compliance API on, the organization's Activity Feed is readable as well. The wildcards stop short of vault credential secrets, webhook signing secrets, key material, and telemetry destination header values.

**Comment 3: requested change.** Remove the statement and attach `AnthropicSelfHostedEnvironmentAccess` to the principal the worker authenticates as. Among managed policies sufficient to run a self-hosted sandbox worker, it is the narrowest. Its actions are `ProcessEnvironmentWork`, `GetEnvironment`, `GetSession`, `UpdateSession`, `GetSkill`, and `CallWithBearerToken`, with no wildcards.